A logistics company wants Claude Opus 5.6 to draft shipment exception notices, and its developer is in the Google Cloud console wondering where to start. The company uses Claude Models on Google Cloud (Google managed), where this model returns 403 errors until data sharing is on, unless the project is approved for zero data retention. Data sharing gives Anthropic access to prompts to the model and its responses.

Setup begins with two steps:

1. In Model Garden, consent to the Advanced AI Safety Addendum for the project.
2. On the Claude Opus 5.6 model card, click **Enable**, answer the questions, and accept the terms.

The second step differs for a customer with a private offer: accept the offer in Cloud Marketplace instead, and enable the model's location with the `enableModel` API. A third step remains afterward, a `setPublisherModelConfig` request for `claude-opus-5-6` in each location used.